**Why math-olympiad's settings are not driven by budget**

Extra verifiers voting on a proof eventually add nothing, and verifiers on the Haiku tier are treated as less dependable one by one, which calls for "width not depth." These two limits, diminishing returns and an asymmetric noise floor, decide how parameters scale with model capability in Anthropic's competition-math plugin for Claude Code; cost is explicitly ruled out as the constraint. The reasoning and the resulting values for Haiku, Sonnet and Opus are written down in `model_tier_defaults.md`, part of the math-olympiad skill in the anthropics/claude-plugins-official repository.